**`created`, `modified`, `deleted`: a field and a filter**

`operation` appears in two places in the memory version API of Claude Managed Agents (beta). On a memory version, the immutable snapshot of one mutation in a memory store, it holds `created`, `modified` or `deleted`. On ListMemoryVersions it is a filter that selects a single kind of change:

```
GET /v1/memory_stores/{memory_store_id}/memory_versions
```

The `deleted` value means that removals are recorded in the history alongside writes. Requests to memory store endpoints carry `agent-memory-2026-07-22` in `anthropic-beta`.